The namespace may already be there, for example from deploying the sample MCP server, by the time credentials are loaded for a manual MCP tunnel install (Claude Platform research preview). Running `kubectl create namespace mcp-tunnel --dry-run=client -o yaml | kubectl apply -f -` is safe either way, since it is a no-op on an existing namespace. Next, pass `--from-literal=tunnel-token='eyJ...'` for the token Secret and `--from-file=tls.crt=data/tls.crt --from-file=tls.key=data/tls.key` for the certificate Secret, each in its own call to `kubectl -n mcp-tunnel create secret generic`.